**Cloud environment setup changes in Claude Code 2.1.310**

Cloud sessions in Claude Code 2.1.310 received three changes around cloud environments. A Choose file button was added to load an environment's setup script from a file. The session start checklist was improved to show the setup script's output in a scrolling box. The cloud environment dialog was changed to open network access, setup script and environment variables from rows instead of listing every editor at once.